Results from a chemistry lab-notebook assistant are stored by an in-house test rig in a folder layout of its own, with raw content blocks and token usage per run. The maintainer wants charts and transcript comparison, and dreads rewriting the rig to get them.

The full report viewer of the claude-api skill's `/claude-api hillclimb` eval loop, `build-report.mjs`, can display a run directory of a different shape through a small adapter, typically a few dozen lines. The adapter follows `shared/evals/report/SCHEMA.md`, relative to the skill's base directory, and does three jobs. It assembles `Turn[]`, the conversation turns, from the raw content blocks. It computes `RepResult.perf` from `usage`. It declares the metrics. The adapter is then handed to `render()` directly, and the rig's layout stays as it is. Adapters are a full-viewer feature, so this route needs `build-report.mjs` on disk and not just the lite builder.